**Q: A colleague says Zoom's meeting summary templates endpoint has no scope of its own and just uses the user settings one. True?**

Your colleague has it right. According to the granular OAuth scopes reference in the partner-built Zoom plugin (anthropics/knowledge-work-plugins), "Get meeting summary templates" lists `user:read:settings` and `user:read:settings:admin`, the same strings used for reading user settings. The settings endpoints themselves go a step further. "Get user settings" lists `user:read:settings` in unsuffixed, `:admin` and `:master` forms, and "Update user settings" lists `user:update:settings` in the same three forms. The templates endpoint shows only the first two variants, so `user:read:settings:master` is listed for getting settings but not for getting summary templates.